Slide decks are the job of one of Anthropic's own Agent Skills, which a Go program can define once and send again on each request that shares a container. In the Anthropic Go SDK, the definition is an `anthropic.SkillParams` value naming the type `anthropic.SkillParamsTypeAnthropic`, the id `"pptx"` and the version `"latest"`. It goes into a slice assigned to the container's `Skills`, and a code execution tool must accompany it.

```go
pptx := anthropic.SkillParams{
    Type:    anthropic.SkillParamsTypeAnthropic,
    SkillID: "pptx",
    Version: anthropic.String("latest"),
}
skills := []anthropic.SkillParams{pptx}
container := anthropic.MessageCreateParamsContainerUnion{
    OfContainers: &anthropic.ContainerParams{Skills: skills},
}
```